A company adopting Claude Enterprise may have people holding personal accounts on its email domain. One setting pulls those accounts into the company's organization, and there is no way to switch the result back after it is enabled. The setting is called domain claiming, and its permanence is why it deserves careful thought before an admin turns it on during a rollout.